**Exercise: rank three `subject_prefix` values by reach**

In Workload Identity Federation (WIF) for the Claude API, a federation rule's `match` block determines which Kubernetes service account tokens can be exchanged for an Anthropic access token. Its `subject_prefix` is compared with the token's `sub` claim.

**Problem.** A self-managed cluster has the namespaces `inference` and `batch`. For each value below, say who matches. Then decide how to admit a `batch` workload.

1. `system:serviceaccount:inference:inference-worker`
2. `system:serviceaccount:inference:*`
3. `system:serviceaccount:*`

**Solution.**

Value 1 spells out the full subject and has no trailing `*`, so the rule is pinned to the `inference-worker` service account in `inference`. This is the recommended form.

Value 2 is a prefix match across one namespace. It is appropriate only if every service account in `inference` should map to the same Anthropic service account.

Value 3 reaches every service account in the cluster, which means any pod can obtain a federated Anthropic token. The exposure grows if the rule omits an `audience` matcher. It then also accepts the cluster's default-audience tokens, and every pod already has one of those projected.

For the `batch` workload, moving to value 3 is the wrong answer. Create another federation rule and another Anthropic service account for `batch`, and leave the `inference` rule unchanged.

**Principle being tested.** The `match` block should cover the narrowest scope that fits the use case. Four habits get it there: pin both namespace and service-account name, never leave the audience unset, keep a separate rule per namespace, and tie each issuer with inline JWKS keys to just one cluster.